Luc maintains helpers for a French-speaking data team and listed one as `données+rapports` in the team's catalog. Colleagues can't install it in Claude Code.

The cause is the plugin id, which has the form `plugin@marketplace`. Each of the two parts may use only the letters a-z and A-Z, digits, `.`, `_` and `-`, and each must start with a letter or digit. The `é` and the `+` break that rule, and so would a name that begins with `_` or `-`.

Running `claude plugin validate <path>` on the marketplace reports an Error that starts `Claude Code cannot install plugin "x".` and ends `Change this entry's "name".` If the marketplace's own name is at fault, the Error starts `Claude Code cannot install plugins from marketplace "x".` and ends `Change the marketplace's "name".` Luc renames the entry in `marketplace.json` to `donnees-rapports`.